# PayPal, Stripe and Square Compared for Year-End Contractor Lists

The tax-season-organizer skill in Anthropic's Small Business plugin has a year-end mode that assembles a list of contractor payees for 1099-NEC preparation under US federal tax. Its connector query guide treats the three payment processors differently, because they expose different data.

| | PayPal | Stripe | Square |
|---|---|---|---|
| What Claude is told to pull | "Goods & Services" payments sent, not received, during the tax year | Transfers to external accounts, meaning payouts to contractors | Nothing usable |
| Who was paid | Recipient name or email | Recipient name or ID | Not exposed |
| Amount | Total per recipient for the year | Total transferred per recipient for the year | Not exposed |
| Other fields | Transaction type ("Payment" or "Business Payment") and date | Payment description or metadata, to confirm the money was for services | None |
| Left out | Friends & Family payments, refunds, disputes, transfers to the business's own accounts | Payouts to the business's own bank account | Not applicable |

Square's column is empty for three reasons. Its connector shows no payments to external parties, its payouts land in the business's own bank, and contractor pay sits in Square Payroll, which the connector does not reach. The skill instructs Claude to name Square in the Sources section of its output and say that it added nothing, so the omission is visible.

PayPal and Stripe payees raise a further question, because those processors file their own form. The guide says PayPal issues a 1099-K to any recipient who receives USD 600 or more in goods and services payments, and that Stripe issues 1099-Ks to contractors above the threshold. Claude is told to flag this. The accountant then determines whether the business must also issue a 1099-NEC or can rely on the processor's 1099-K.